Members of an Enterprise organization who hold usage-based seats can check how much they personally have used the new unified Claude experience, which brings chat and Cowork together on web, desktop, and mobile. Their usage page lists that activity under the name Chat and Cowork unified, the same label the experience carries in admin settings.